Five places are available for running the code in an analysis: a local computer where execution is isolated, Anthropic's cloud, a Linux box in the lab, a login node of a high-performance computing (HPC) system, and a compute cluster belonging to the user. Choosing among them is a matter of configuring the code execution tools in Claude Science, Anthropic's beta product for scientific work.